The Inspector is a side panel in the Console session viewer, the no-code tool that Developers and Admins use to examine Claude Managed Agents sessions. Pressing the `d` key toggles it. It has five tabs, named **Session**, **Events**, **Tools**, **Resources** and **Threads**, and it is offered in addition to the viewer's transcript and timeline minimap.